**I added per-OS programs to our Claude Desktop status line, figuring the machines we haven't updated would just ignore the new part. Now those machines show no status line at all.**

Older versions don't skip it. In Claude Desktop on 3P, `platformOverrides` is the attribute of `sessionStatusLine` that sets a different program for Windows, macOS or Linux. An older version of the app that finds `platformOverrides` rejects the whole `sessionStatusLine` setting and shows no status line, so it doesn't run the setting's own `command` either.

Add `platformOverrides` only after all devices are updated. Until then, leave it out of the setting.